For weeks, Owen has chatted with Claude Code in a VS Code panel while building websites. Today he opens a terminal on his Mac, types `claude`, and gets `command not found`. He looks for `~/.local/bin/claude` and finds nothing, which puzzles him because the panel works.

Nothing is broken. The Claude Code VS Code extension carries a private copy of the command-line program inside its own extension directory and uses it for the chat panel. The extension neither adds that copy to PATH nor places `claude` in `~/.local/bin`, so on a machine with only the extension that file doesn't exist.

To get a terminal command, Owen runs the standalone Claude Code install, which on macOS or Linux is:

```bash
curl -fsSL https://claude.ai/install.sh | bash
```

That installer puts the program at `~/.local/bin/claude`.